`page.Data` holds the message batches of the single page that `client.Messages.Batches.List()` returns in the Anthropic Go SDK. For manual pagination, wrap the work in `for page != nil`, range over `page.Data`, and move forward with `page, err = page.GetNextPage()`. The `err` variable is inspected after the loop has finished.

```go
page, err := client.Messages.Batches.List(context.TODO(), anthropic.MessageBatchListParams{
	Limit: anthropic.Int(20),
})
for page != nil {
	for _, batch := range page.Data {
		fmt.Println(batch.ID)
	}
	page, err = page.GetNextPage()
}
if err != nil {
	panic(err.Error())
}
```